At midnight a database administrator opens a settings file, spots something odd and spends an hour chasing it, only to find that the graphs pointed elsewhere. Sachin Malhotra, an engineer on Anthropic's Continuous Integration team, made a similar mistake during an incident: he drew an assumption from a config file before checking the metrics. Claude, acting as the team's on-call first responder through Claude Tag, recorded it in lessons.md, the running incident log that it appends to on its own. In his August 18, 2026 article Malhotra called it his favorite entry. It reads: "query the data first, then theorize. Config tells you what could go wrong; metrics tell you what did." Every new investigation begins by reading lessons.md, so that advice is in front of Claude each time.